Authentication to the Tunnels API in Anthropic's MCP tunnel Helm chart (Claude Platform, research preview) comes in two forms that differ in who handles credentials. Programmatic access, the recommended form, uses Workload Identity Federation with a rule scoped to `workspace:manage_tunnels`; the chart's setup component fetches the tunnel token, generates a CA and server certificate, registers the CA with Anthropic and stores everything in a Secret. In the manual form, the operator copies the token from the Claude Console, generates the CA and server certificate, registers the CA in the Console and provides the credentials as Secrets.